The `/claim-chart` skill in Anthropic's claude-for-legal repository attaches case citations to the issues that Claude is told to flag on a patent infringement chart. Induced infringement under §271(b) carries two: *Commil USA, LLC v. Cisco Systems, Inc.*, 575 U.S. 632 (2015) and *Global-Tech Appliances, Inc. v. SEB S.A.*, 563 U.S. 754 (2011). Divided or joint infringement under §271(a) carries the directs/controls test of *Akamai Techs., Inc. v. Limelight Networks, Inc.*, 797 F.3d 1020 (Fed. Cir. 2015) (en banc).